# How Code Review for Claude Code examines a pull request

Code Review for Claude Code is an automated reviewer for GitHub pull requests (PRs). It is offered on Team and Enterprise plans, except to organizations with zero data retention enabled. A fleet of specialized agents studies the changes in a PR against the full codebase, searching for logic errors, security vulnerabilities, broken edge cases, and regressions. Each problem it finds is posted as an inline comment on the line of code where the problem sits.

A review moves through three stages. In the analysis stage, several agents read the diff and the code around it in parallel, and each one looks for a different class of issue. In the verification stage, the results are checked against how the code actually behaves, which filters out false positives. In the reporting stage, duplicate findings are removed, the rest are ranked by severity, and the inline comments are posted. Every finding carries a collapsible extended reasoning section, and expanding it shows why Claude flagged the issue and how it verified the problem. When a review turns up nothing, Claude leaves a short confirmation comment on the PR.

The output is advisory. A review neither approves nor blocks the PR, so the team's existing review workflow stays as it was.

Reviews finish in 20 minutes on average, and their cost grows with the size and complexity of the PR. That usage is billed separately through usage credits and is not deducted from the usage included in the plan.